# Troubleshooting a Zoom Video SDK Join That Hangs on Windows

These questions follow the video-sdk/windows skill in the partner-built Zoom plugin for Claude, published in the anthropics/knowledge-work-plugins repository.

**Why does `joinSession()` seem to work while nothing else happens?**
The Zoom Video SDK for Windows sends callbacks such as `onSessionJoin()` and `onError()` through Windows messages. An application that never processes those messages sees an apparently successful join and then no callbacks. The skill ranks this missing message pump as the #1 cause of hanging joins.

**What fixes it?**
A message pump, meaning a loop that retrieves and dispatches Windows messages, goes in the main loop:

```cpp
while (running) {
    MSG msg;
    while (PeekMessage(&msg, NULL, 0, 0, PM_REMOVE)) {
        TranslateMessage(&msg);
        DispatchMessage(&msg);
    }
    // Your application logic
    Sleep(10);
}
```

**Which programs need to add it?**
Console applications, programs with custom main loops, and applications that don't use standard WinMain/WndProc. A GUI application built on WinMain with a standard message loop has one already.

**How much of the delegate must be written?**
All of it. `IZoomVideoSDKDelegate`, the interface that declares the callbacks, has 70+ pure virtual methods, and each needs an implementation even when the body is empty, as in `void onProxyDetectComplete() override {}`. Because the interface changes from one SDK version to the next, the complete list is in the `zoom_video_sdk_delegate_interface.h` of the version in use.

**What comes before deeper troubleshooting?**
The skill says to consult Zoom's official samples whenever the SDK behaves unexpectedly. They demonstrate correct message pump implementation, audio connection strategy, error handling and memory management.